The `version` field on a Claude Managed Agents agent update (`POST /v1/agents/{id}`) is optional, and it selects how the update is applied. When supplied, it must be at least 1 and it enables optimistic concurrency, meaning that the update is checked against the agent's current version number. When left out, the update applies unconditionally. Including `version` is the recommended default, and it suits interactive callers.